An error such as `wsl: Unknown key 'automount.crossDistro'` or `execvpe(/bin/bash) failed: No such file or directory`, seen while running a Ralph loop in Claude Code on Windows, matches a known problem. Messages like these appear when the `bash` command picks up WSL bash, which is often misconfigured, where Git Bash was needed. The part that fails is the Stop hook of the Ralph Loop plugin, whose README records both messages under Windows Compatibility.